**Seeing the Plugins created under an organization**

An inventory of an organization's Plugins spans those held in the organization's own plugin marketplaces as well as those in the personal plugin marketplaces of its members. The Claude API returns both in one listing that puts the newest first, and adding a `plugin_id` to the path fetches one Plugin.

```http
GET /v1/organizations/plugins
GET /v1/organizations/plugins/{plugin_id}
```

The first beta endpoint is List Plugins and the second is Get Plugin.